**The Files API combined with the code execution tool**

The Files API and the code execution tool work together on the Claude API to keep large artifacts out of the context window. You upload a file such as a CSV through the Files API, then mount it into the code execution tool's sandbox. Claude runs pandas against the file there, and only the answer reaches context. The pairing fits tasks like computing one aggregate from a big file, for example the total paid on collision claims in a 5,000-row ledger. Code execution also bills for sandbox container time beyond a free monthly allowance.